**The `--` separator in the MCP Inspector web and TUI clients**

A bare `--` on the `mcp-inspector` command line tells the MCP Inspector's web and TUI clients that every later argument belongs to the target server command. The Inspector forwards those arguments instead of parsing them.

```bash
mcp-inspector node build/index.js -- --config /etc/myserver.conf --verbose
```

Here the server started by `node build/index.js` receives `--config /etc/myserver.conf --verbose`. If the `--` were removed, the Inspector would treat `--config` as its own flag for opening a read-only session file. The CLI client (`--cli`) splits on `--` in the opposite direction.